**Q: I saw something called OpusClip while browsing Claude plugins. What is it for?**

OpusClip is a plugin listed in the Claude marketplace at claude.com/marketplace/plugins/opusclip, under the tagline "Turn long videos into viral short clips". According to its listing, it takes long videos and turns them into short clips that are ready to post, and this happens inside Claude. The listing describes a process that starts with a video file or a YouTube URL that you submit for AI clipping. From there you can read the clips and their transcripts, refine the edits, group clips into collections, and schedule or publish them to your connected social accounts from chat.